# Exercise: predict the prefix-check result for five multi-model Claude routes

Background: on the Claude API, a replayed `thinking` block passes a model check (can this model read it?) and then a prefix check (is the conversation before it unchanged?). `prefix_mismatch_behavior` is `"error"` or `"drop_block"`. `prefix_diff.py` is the script that compares successive requests.

**Questions**

1. Claude Sonnet 5.5 hands over to Claude Opus 5.5, each with its own fixed prompt, in `"error"` mode.
2. Same prompts and mode, but Opus 5.5 to Sonnet 5.5 and back.
3. The other model is Claude Opus 5, with its own prompt.
4. Claude Fable 5.1 downgrades to a model that cannot read its blocks, and a fallback banner added to `system` is never removed. The route then returns.
5. `prefix_diff.py` flags the first switch of a route. Is that proof of a break?

**Answers**

1. On 2026-12-16 this returned a 400 at the switch, on Sonnet 5.5's block.
2. On the same date the 400 came at the return, again on Sonnet 5.5's block. In `"drop_block"` mode, only the other model's blocks are dropped.
3. It passes. Opus 5's blocks were observed to carry no conversation record. Blocks a model cannot read are also never prefix-checked.
4. The older model's turn reports only the model drop. The first Fable 5.1 turn afterward reports `system_rerendered`, because its blocks were minted under the old text.
5. No. The script passes a round trip through a model that doesn't run the check, identified by Claude API ID, when the return undoes the `system` or `tools` change. Otherwise it doesn't know which models read each other's blocks, so it can flag a first switch, or a return replaying the other model's new blocks, that the API accepts. The preserved-thinking probe confirms either case.